**Returning several selected enum values to an MCP server**

Letting a user choose multiple values in an elicitation is useful only if all of those values can travel back to the Model Context Protocol (MCP) server. A list of selections needs an array in the response. SEP-1330 (created 2025-08-11) addressed this by proposing that array be added as an `additionalProperty` type in `ElicitResponse`. The proposal captures the design at the time of acceptance, so anything altered in the protocol afterward is documented in the current MCP specification and its changelog.